**Noticed write failures on our EFS bucket Friday evening, but requests still succeed. Fine to leave it until Monday?**

No. Tell your Anthropic account team now and start the fix. In Enterprise Frontier Safeguards (EFS, in beta), Sealed Safety Data, meaning the encrypted prompts, responses, and model reasoning, has nowhere else to go when your bucket rejects writes. Anthropic doesn't redirect it to Anthropic-managed storage, whether you use Amazon S3 or Google Cloud Storage.

Anthropic retries failed writes for a limited time, then deletes whatever never reached your bucket. A weekend is long enough to lose data: on Amazon S3 outside Claude Platform, deletion can come as early as about a day after the request. Your requests are succeeding because of a grace period of up to 24 hours, after which Anthropic might refuse them.